Pydantic models plus a choice of synchronous or asynchronous clients are what Python developers get for the Claude API by installing `anthropic` from PyPI (latest release `2.25.0`), Anthropic's Python SDK. For projects that run in a browser or on Bun, Deno, or Node.js, the matching official package is on npm: `@anthropic-ai/sdk` (latest release `1.25.0`), Anthropic's TypeScript SDK.